An update to the latest SDK version was the prerequisite for reacting to a single cause of a Claude API error without parsing the response body. After the update, code could target a dedicated exception class for that cause, or a constant when written in Go. The error also exposed the code, message, and details that the API had returned. Anthropic added this capability, called error codes, to the SDK on November 4, 2026.